# How to enter Claude Desktop on 3P settings in the Enterprise Admin Console

Use these steps when your organization configures Claude Desktop on third-party (3P) from the Enterprise Admin Console, the browser-based place where administrators keep the app's configuration in the organization's settings on claude.ai.

1. **Open the right section.** On claude.ai, go to **Organization settings** and find **Desktop 3P**. Each field in that section sets one of the documented configuration keys.

2. **Choose how to write the values.** You have three options:
   - Enter each value in its own field.
   - Import a configuration file.
   - Use the Admin API to replace the whole configuration as one nested JSON document. This option replaces everything, so the document you send has to describe the complete configuration you want.

3. **Handle exceptions with a permission policy.** A permission policy sets the settings that differ for one group of users. If a single group needs a different value from everyone else, put that value in a policy for the group.

4. **Check values before you save them.** A value set in the console needs no approval from the user. Don't count on an approval step on each person's device to catch a mistake.

These input methods differ from configuration written on a device, where a macOS profile or the Windows registry carries values as strings and the Linux managed file takes JSON. In the console, you work with fields, an imported file, or JSON in an Admin API request.